A software developer at a biotech startup is asked to adapt an example lab data converter to the company's proprietary file format, and he needs to know which piece of code does what. The converter is the instrument-data-to-allotrope skill from the bio-research plugin in Anthropic's knowledge-work-plugins repository, which turns instrument files into Allotrope Simple Model (ASM) format. Its `scripts/` folder holds four scripts:

- `convert_to_asm.py` is the main conversion script.
- `flatten_asm.py` converts ASM to a 2D CSV.
- `export_parser.py` generates standalone parser code.
- `validate_asm.py` validates the quality of ASM output.

The skill calls itself an example skill and suggests extending `scripts/` to handle proprietary instrument formats or internal data standards, so this folder is where his work belongs. It also says to always validate ASM output before delivering it to the user:

```bash
python scripts/validate_asm.py output.json
```